**Request features Claude Opus 4.8 accepts and Claude Fable 5.2 rejects**

Claude Opus 4.8 takes three Messages API request features that Claude Opus 5 also takes:

- `thinking: {type: "disabled"}`, which turns thinking off.
- Forced tool choice, meaning `tool_choice` set to `any` or `tool`.
- The `computer_20251124` computer use tool.

Each has to be removed or replaced for Claude Fable 5.2, which answers the first two with a 400 error. The computer tool also draws a 400 error, on all platforms but Amazon Bedrock, so Bedrock integrations are the exception to that third replacement.